A C# service that drafts hotel guest replies wraps its Claude API calls in `catch (AnthropicException)`. Two kinds of failure still escape: slow requests and streams that break partway.

In the C# Claude SDK, those two arrive as .NET's own types. A client timeout, when the SDK stopped waiting, is `TaskCanceledException` in `System.Threading.Tasks`. A connection that drops mid-stream is `IOException` in `System.IO`. The service needs a separate `catch` block for each.

`AnthropicException` covers the other SDK errors, and narrower classes in `Anthropic.Exceptions` divide them up:

| Class | Catches |
| --- | --- |
| `AnthropicApiException` | Every error response |
| `AnthropicSseException` | An error event in a stream |
| `AnthropicServiceException` | Both error responses and stream error events |
| `AnthropicIOException` | A connection failure before a response arrives |

The similar names hide a timing difference: `AnthropicIOException` applies before any response, while `System.IO`'s `IOException` applies once streaming is underway.